`BetaComputer<Tool>Input` is the naming pattern for the parsed input types, found in `anthropic.types.beta`, that a computer toolset driver receives in the Anthropic Python SDK. Each desktop tool is a method on your `BetaAbstractComputerToolset20260801` subclass with the parameters `(self, context: BetaToolsetCallContext, input)`. The docstring of the input type is the tool's contract. In this example `self.backend` is your own object that reaches the desktop.

```py
from anthropic.tools.computer import BetaAbstractComputerToolset20260801, BetaScreenshotResult, BetaToolsetCallContext
from anthropic.types.beta import BetaComputerScreenshotInput

class MyDesktop(BetaAbstractComputerToolset20260801):
    def __init__(self, backend, **options):
        super().__init__(**options)
        self.backend = backend

    def screenshot(self, context: BetaToolsetCallContext, input: BetaComputerScreenshotInput) -> BetaScreenshotResult:
        return BetaScreenshotResult(data=self.backend.png_base64())
```